A consultant is moving a client's nightly job, which pulls Anthropic's cases about flagged messages, from the direct Claude API to AWS. She has swapped the URL and the credentials and wonders whether anything is missing. The Claude Platform on AWS example for List Review Cases (`GET /v1/compliance/review/cases`, in the beta Claude API reference) has one more line, a header that sends the workspace:

```bash
curl https://aws-external-anthropic.$AWS_REGION.api.aws/v1/compliance/review/cases \
    -H 'anthropic-version: 2026-10-21' \
    --aws-sigv4 "aws:amz:$AWS_REGION:aws-external-anthropic" \
    --user "$AWS_ACCESS_KEY_ID:$AWS_SECRET_ACCESS_KEY" \
    -H "x-amz-security-token: $AWS_SESSION_TOKEN" \
    -H "anthropic-workspace-id: $ANTHROPIC_AWS_WORKSPACE_ID"
```

She sets `ANTHROPIC_AWS_WORKSPACE_ID` so that `anthropic-workspace-id` has a value. The header was absent from the old job because the direct Claude API example doesn't send it. The example for Google Cloud (Anthropic managed) doesn't send it either.